**Q: To make my context document for the AI Fluency for K-12 Educators course, do I open an AI chat first and let it get things going?**

Hold off on the chat. In this Claude Academy exercise, which produces a reusable document giving AI context about you, the first step is about 5 minutes in your own notes, writing down your values. Your teaching and your judgment about AI are both grounded in what you value. Jot down:

- What you most want students to become because of your teaching, such as independent thinkers, collaborators, ethical decision-makers or confident learners.
- Your most ambitious goal for your classroom.
- Which of those goals careless AI use could undermine.
- One way AI might free up your time for higher-impact work.

You share these notes with the AI in the next step.